Getting agentic coding tools from a handful of early adopters to an entire engineering organization is, in Anthropic's framing, the critical question for technical leaders. The question arises because, by Anthropic's account, tools like Claude Code had over the preceding year turned into table stakes for engineers and "a force multiplier for organizations of all sizes." Both the claim and the question appear in the foreword of Anthropic's guide on scaling agentic coding across an organization.